**Do I need to hand-instrument tools run by the Managed Agents session tool runner?**

*I was about to wrap every tool in my own OpenTelemetry span, since I figured the Anthropic SDK only traces outgoing requests. We're on Go.*

You can skip the wrappers if all you want is a span per tool run. With Managed Agents, the Go SDK traces each tool that its session tool runner runs, in addition to the requests your code sends. The Python and TypeScript SDKs do the same, and those three are the languages named for this behavior. It requires SDK tracing to be set up, including a registered tracer provider. Managed Agents support for SDK tracing is listed on the Claude API, Claude Platform on AWS, and Claude Models on Google Cloud (Anthropic managed).